**If I type an answer into an exercise in a Claude Academy card, can Claude see it and give me feedback later?**

Not through the card. With the Claude Academy connector, material from Anthropic's learning site can appear as an interactive card, and most exercises run inside it in recent versions of the Claude desktop app or of Chrome on a computer. Whatever you type into one of those exercises isn't saved. The card also doesn't send your input to the Claude Academy connector, and it doesn't send it to Claude. Claude therefore does not receive your exercise answers from the card, and they are not stored for later.